The JWT example route in the Zoom plugin's `ui-toolkit/web` skill, written for the Zoom Video SDK UI Toolkit, is a Next.js `POST` handler. It reads `sessionName`, `role` and `userName` from the request's JSON. When `sessionName` is missing or `role` is undefined, it answers with status 400 and the error "Missing params". Otherwise it sets `iat` (issued at) to the current time in seconds and `exp` (expiration) to two hours later.

```typescript
const { sessionName, role, userName } = await request.json();

if (!sessionName || role === undefined) {
  return NextResponse.json({ error: 'Missing params' }, { status: 400 });
}

const iat = Math.floor(Date.now() / 1000);
const exp = iat + 60 * 60 * 2; // 2 hours
```